Catching `anthropic.BadRequestError`, the Claude Python SDK's exception for HTTP 400, is how fallback credit retry logic knows to move to a simpler retry. No other error should trigger that step.

```python
try:
    response = send("claude-opus-4-8", retry_messages, retry_token)
except anthropic.BadRequestError:
    ...  # go on to the next, simpler attempt
```

Here `send` wraps `client.beta.messages.create` with the beta header `fallback-credit-2026-07-01`, and `retry_token` is the credit token from the refusal. A 529 error reporting that redemption is temporarily unavailable is different: the token is kept and the SDK retries the call.